**Configuration review: the Claude app in the Google Admin console**

An admin at a Console organization that uses SCIM provisioning asked for a review of a change meant to fix single sign-on (SSO) failures. The same review holds for Claude Enterprise plans, while Team plans have no SCIM provisioning. The submitted summary read:

| Setting | Submitted value |
|---|---|
| SAML email attribute | Basic Information → Primary email |
| SAML Name ID | Custom schema field |
| SCIM email attribute | Not checked |

**Finding 1: only one tab was updated.** SCIM auto-provisioning, which creates seats, and SAML attribute mapping, which serves login, are configured separately on different tabs of the same Claude app. Updating one and missing the other is a common slip. Open Apps → Web and mobile apps → [Claude app] → Auto-provisioning, record which attribute maps to email, and compare it with the email source in the SAML attribute mapping section.

**Finding 2: an alias is the first suspect.** The most common mismatch has SCIM sending an alias while SAML sends the primary email, or the other way round. Use `primaryEmail` on both sides. It is Google Workspace's most reliable source, preferable to aliases, custom schema fields and addresses derived from organization units.

**Finding 3: Name ID depends on a custom field.** Custom schema fields can be blank for some people and may send a different value than SCIM. Name ID, found under SAML → Service provider details, determines the login email and should be Basic Information → Primary email.

**Finding 4: no individual was checked.** Pick an affected person in Directory → Users → [User] and compare the Primary email with any listed Alias emails to confirm the mismatch.